**Q: We switched a new hire to the "Custom" role, and now when he signs in to Claude he just gets his settings page. No chat, nothing. Is his account broken?**

That's what a member of a Claude Enterprise organization sees when their custom roles don't grant any product access: they land on their settings page at sign-in, with no products available to use. Once a member's role is "Custom," access is governed entirely by the custom roles assigned to their groups. Check which groups he belongs to and whether their roles grant a product such as chat, Claude Cowork, or Claude Code. The product must also be enabled at the organization level.